**Q: Once I've picked a supplier in Claude for Manufacturing, does a PO go out? What actually happens next?**

No purchase order is raised. The `supplier-quote-request` skill tells Claude to say so plainly, as in *"Recorded: Example Finishing, decided by Dana Whitfield, 27 Oct 10:05. No purchase order has been raised and nothing has gone to any supplier."* The status in the `## Sourcing events` block on the Open work page is then set to `decided`, and the selection record is saved there as `sourcing/<event-id>/decision.txt`. Award and regret notes are drafts written on request, one per supplier, and each passes through the outbound check. A regret note never carries the winning price or the winner's name.